# Troubleshooting: a remote MCP server went from "connected" to "pending"

**Applies to:** the Claude Agent SDK in TypeScript and Python, with a remote MCP (Model Context Protocol) server.

**Symptom.** The server showed `"connected"` earlier in the session. A later call to `mcpServerStatus()` in TypeScript, or `ClaudeSDKClient.get_mcp_status()` in Python, returns `"pending"`. You did not touch the configuration.

**Cause.** Claude Code is reconnecting to the server and reports `"pending"` while it does so. A remote server's status can change in this way at any point after it has connected.

**What happens next.** If five reconnection attempts fail, the status becomes `"failed"`, or `"needs-auth"` when the server has to be authorized again. For an HTTP or SSE server, `"failed"` is not necessarily final. After a transient error Claude Code goes on retrying in the background, and the server can come back to `"connected"` with no call from your code.

**What to do.**

1. Check the status again later instead of treating `"pending"` as an outage.
2. To trigger a retry yourself, call `reconnectMcpServer()` in TypeScript or `ClaudeSDKClient.reconnect_mcp_server()` in Python.

**A similar symptom with different causes.** `"pending"` can also appear in the init message, the `system` message with subtype `init` that Claude Code sends at the start of each query. There it means that the server hasn't connected yet, that its tool list came from the cache, or that the connection deadline expired. In the deadline case, timing decides whether you see `"pending"` or `"failed"`. An init status of `"pending"` is not a failure by itself, and a later status check tells you how the connection turned out.